**External sharing of Claude artifacts**

Claude artifacts can be shared with people outside a user's organization, on one condition: the organization's admin has to allow it. Anthropic announced this external sharing when Claude Docs, Claude Slides, and Claude Design came out of beta. Admins also gained a second artifact control in that announcement, the choice of which artifact templates their organization uses.